# Code review: choosing a user profile ID for each request

This Python helper comes from a product on Claude Platform that offers Enterprise Frontier Safeguards (EFS) to its own customers ("end customers"). The product contains one promptable offering and one non-promptable offering. The helper picks the user profile ID that is sent on each request. All names are the application's own.

```python
def profile_for(customer, offering):
    if customer.id in dedicated_profiles:
        return dedicated_profiles[customer.id]
    return SHARED_NON_PROMPTABLE_PROFILE

def weekly_job(customer):
    dedicated_profiles[customer.id] = make_new_profile(customer)
```

**Blocking: `offering` is never read.** A promptable request from a customer with no dedicated entry falls through to the shared profile. Promptable traffic must not go under a shared user profile, and having both kinds of offering in one product is no exception. Raise an error on that path.

**Blocking: the map holds one profile per customer.** A single profile per end customer is right for a promptable offering, but an end customer that serves Claude to its own customers needs two. The structure can't represent that case.

**Blocking: `weekly_job` rotates profiles.** An end customer's user profile shouldn't change. Where a change is needed, it can't happen more than once in any 30-day period, so a weekly swap breaks the rule. Remove the job.

**Check: who reaches the fallback.** On Claude Platform, one profile marked as non-promptable can cover the non-promptable offering's end customers, apart from those who must be eligible because they store their own safety data and review their own Safety Cases. Each of those needs a separate profile, so confirm that they all have entries.

**Note for on-call.** A restriction or ban on the shared profile reaches every end customer it covers.